**Why does the EFS S3 setup create seven IAM roles for Anthropic when we won't use every feature? And can those roles read our transcripts?**

Every Enterprise Frontier Safeguards (EFS) bucket setup on Claude Platform includes all seven, used or not, so that changing what you keep in the bucket later needs no update. They are ingest, read, maintenance, media-erasure, verify, transcripts and review.

The transcripts role writes under `transcripts/` and can list and permanently delete there, but it cannot read a transcript. The review role can't read one either, and it cannot write, change or delete your responses, although it does read and list them. Anthropic names each session's job in a source identity. Within the review role, only `anthropic-efs-review-removal` can delete, and it covers review cases, summaries and notices.